A founder of a two-person online shop keeps a list of small tools she wishes she had, and assumes each would need developers she cannot afford. Anthropic growth marketer Austin Lau speaks to that assumption in a January 26, 2026 Anthropic article. He said that a few years earlier, building something like his ad workflows would probably have required a team of engineers for support. With a tool like Claude Code, he said, a non-technical marketer can go out and build such things. His own examples were a Figma plugin for ad variations and a Google Ads copy workflow. In his words, "the gap between 'I wish this existed' and 'I can actually build this myself' is actually much smaller than people realize."